A hiking trail guide logs an alert whenever Claude's reply arrives without reasoning. The alerts pile up on messages such as "thanks" and "what does switchback mean?", while multi-day route questions come through with reasoning attached.

This pattern matches adaptive thinking on the Claude API, under which Claude skips thinking on requests that it can answer directly. Of the causes of a response with no thinking block, this one is the most likely, so it is the first to check. The others are a model that keeps thinking off until `thinking` is set, a forced tool call, and a setting changed during a tool loop.

The developer removes the alert for simple messages. If a skipped request did need more reasoning, raising effort is the fix, although no effort level guarantees a block.